**A comparison of tool groups in the Things (AppleScript) extension**

The Things (AppleScript) extension for Claude Desktop works with the Things personal task manager through 21 tools, which are named operations listed on its Claude marketplace page. Sorting those names shows how the set divides between tools that change data and tools that retrieve it.

| Group | Count | Tool names |
|---|---|---|
| Creation | 2 | `add_todo`, `add_project` |
| Update | 2 | `update_todo`, `update_project` |
| Retrieval, named for a list | 7 | `get_inbox`, `get_today`, `get_upcoming`, `get_anytime`, `get_someday`, `get_logbook`, `get_trash` |
| Other retrieval | 6 | `get_areas`, `get_todos`, `get_projects`, `get_tags`, `get_tagged_items`, `get_recent` |

Creation and updating are the small groups. Each has one tool for to-dos and one for projects, making four of the 21.

Retrieval is the largest part of the extension, with 13 tools that start with `get_`. Seven of these take their names from the inbox, today, upcoming, anytime, someday, the logbook and the trash. The other six are named for areas, to-dos, projects, tags, tagged items and recent items.

To-dos and projects are covered from three directions: a to-do has `add_todo`, `get_todos` and `update_todo`, while a project has `add_project`, `get_projects` and `update_project`. Areas have one tool bearing their name, `get_areas`. Tags have two, `get_tags` and `get_tagged_items`.

The table accounts for 17 tools; the other four are named for searching and showing items.